Sending every Claude API request and handling every response yourself is the working style of the `ant` CLI, Anthropic's client SDKs, and its libraries. A developer who would rather have tool execution, the runtime, and the agent loop supplied should look one level up, where the choices are Claude Managed Agents, the Claude Agent SDK, and Claude Code.